**Where to see concurrent LLM calls applied to several audiences**

A developer who wants to analyze how market changes affect customers, employees, investors and suppliers, without handling the groups strictly one after another, can find a worked Python example in the Claude Cookbook. The impact analyses for the groups are processed concurrently, a pattern called the parallelization workflow. It is the second example in Anthropic's "Basic workflows" notebook, dated December 19, 2024. That code exists to illustrate the core concept and is explicitly not production code.